`aws::Client` is the Rust SDK's beta client for Claude Platform on AWS. It offers three explicit ways to authenticate: `Auth::ApiKey` for an API key sent as a bearer header, `Auth::provider()` with `aws_credential_types::Credentials` for an AWS access key and secret that sign with Signature Version 4 (SigV4), and `Auth::Profile` for SigV4 with a named profile. The `.region()` method sets the AWS region. Two commands add it to a project:

```bash
cargo add anthropic --features aws
cargo add tokio --features macros,rt-multi-thread
```